A fallback from one Claude model to another needs no special copy of the history. Each model receives the identical messages with all thinking blocks included, apart from omitting `role: "system"` messages for a model that rejects them. The preserved-thinking beta settings don't need to be toggled either: carry the beta header through the switch. On models that run the check, a request whose `thinking` type is `adaptive` can carry the binding object, so keep sending that object, `block_binding`, after the model changes.